Conversation history in the Claude Messages API influences later parallel tool use, which is Claude's requesting of several tools in one turn. If an assistant turn holds multiple `tool_use` blocks and the application returns their `tool_result` blocks in separate user messages, that history "teaches" Claude to avoid parallel calls, and they become less frequent. Putting all the results into one user message maintains the parallel behavior. For async tools, an optional feature for slow custom tools, this grouping applies to each call's first result block.